"Voice is constant, tone flexes" is one of the key design decisions that Tribe AI lists for Brand Voice, its plugin for Claude Cowork. The plugin's README calls it "a clear mental model for enforcement." Under this model the brand's voice stays the same, while formality, energy and technical depth adapt to the context, such as a cold email, an enterprise proposal or a LinkedIn post.